Before recommending a new tool to her department, an operations manager called Hannah likes to know which kinds of work it is meant for. Her colleagues organize webinars, follow up with leads and administer accounts, and she wants to check whose tasks a Claude add-on would touch.

The Livestorm listing in the Claude marketplace answers this by grouping its example prompts under five use cases:

- Event & Session Management
- Attendee Registration
- Engagement & Lead Scoring
- Event Impact Analysis
- Team Management

Each heading comes with one sample request. Hannah can map them to her people: the organizers fit the first two, the sales staff fit Engagement & Lead Scoring, whoever reports results fits Event Impact Analysis, and the account administrator fits Team Management.